**Settings > Billing: editing a Claude account's Tax or VAT ID**

Settings > Billing is where a paid Claude account's Tax or VAT ID is added or changed after signup.

1. Log in to your Claude account.
2. Click your initials or name in the lower left corner and select "Settings".
3. Go to Settings > Billing.
4. Click "Update" next to your payment method.
5. Enter or modify the Tax or VAT ID in the payment update form.
6. Save your changes.

The new details apply to future billing cycles only.